An auditor at an engineering firm asks what happens if Claude Code cannot read company policy at the moment an employee's add-on loads. Does the add-on slip through?

Under `allowManagedModsOnly`, an option of the built-in `sec-default` plugin, it does not, because the option fails closed. If the read of managed settings is refused (a hook beneath denies it) or the plugin's hook fails, its `.catch` keeps the person's hooks module out and names the failure in the debug log. An unreadable policy therefore keeps every person's mod out at load. A plugin that uses nothing still passes, unless it sits in a dev-mods folder.

Two conditions matter. The rule exists only where `sec-default` is seated, meaning placed in the plugin chain; elsewhere mods load as they do without it. And where managed settings define `prependPlugins`, that list must name `sec-default` for the option to apply.